**I'm new to running Claude on Google Cloud, the Anthropic-managed kind, and I can't work out what URL registers an encryption key. Help?**

On Google Cloud (Anthropic managed), the operation is Create External Key, which makes a KMS key config owned by your organization. Send a POST to:

```
https://claude.googleapis.com/v1/projects/$ANTHROPIC_GOOGLE_CLOUD_PROJECT/locations/global/claudeOrganization/invoke/v1/organizations/external_keys
```

Reading left to right, the host is `claude.googleapis.com`, followed by your Google Cloud project in the `$ANTHROPIC_GOOGLE_CLOUD_PROJECT` variable, the location `global`, and the segment `claudeOrganization/invoke`. After that comes `/v1/organizations/external_keys`, the same path used on `api.anthropic.com`. That's why `v1` appears twice in the URL, and both occurrences belong there. Authenticate with a Google access token sent as a Bearer token.